**Lecture note: why a valid signature doesn't settle a workload authorization grant**

A self-hosted Claude Managed Agents deployment obtains MCP server access tokens by sending an OAuth authorization server a signed JWT called a workload authorization grant. It goes under the RFC 7523 JWT bearer grant type, with `resource` and `scope` parameters. The server has three separate questions to answer.

*Is this a real grant from a trusted deployment?* The `typ` header must read `oauth-wag+jwt`, following the Workload Authorization Grant draft specification. The signature must verify under the key set trusted for `iss`, using `RS256`, `ES256`, `ES384`, or `ES512`. A self-signed grant or client assertion has to fail on its signature.

*Which agent is asking?* A deployment's signature doesn't answer this, because the deployment's users create agents. The server reads `iss` and `agent_id` together and looks for that pair among the agents that the operator listed for it. A new agent that the operator never listed is refused even when the signature is good. Matching on `sub` is unsafe because the value can change, and a claim that agents share doesn't single one out.

*May that agent have what it asks for?* Users also choose the MCP server, the scope, and the tenant (`aud_tenant`). The server confirms that the agent can use the MCP server named in `resource` and can have the requested `scope`. An absent `scope` doesn't skip the question: the agent must be allowed the server's default.

Because those choices are in users' hands, every check runs on each request, and an earlier approval doesn't carry over.